Tavily's plugin for Claude Code includes a research skill that runs AI-powered research, which its marketplace listing describes as comprehensive. The research synthesizes multiple sources into a report with citations. How those citations appear is configurable, and four formats are named: numbered, MLA, APA and Chicago. The skill sits alongside the plugin's search, extraction, crawling and map skills.